`booking-operations` is the meeting-management skill in the Zeeg plugin for Claude. Working through the Zeeg MCP tools, it books, reschedules, cancels or hands over Zeeg meetings, marks no-shows, and finds open times. It is meant to be used when a user asks to schedule someone, find a slot, or move or cancel a booking.